An office administrator at a dental lab follows along as Claude links the lab's scheduling account through Zapier. She opens `docs.zapier.com/mcp/how-tools-work.md` to read about the tools involved and cannot find two of them.

The Zapier reference in the build-connector skill of Anthropic's Small Business plugin notes that gap. `list_zapier_connections` and `manage_zapier_connections` are not documented on that page, yet connecting an app's own account depends on them. `list_zapier_connections` lists the owner's connected accounts for an app. `manage_zapier_connections` connects a new account, sets the app's default connection, or does both. In practice, after the owner signs in on Zapier's page, Claude uses the first tool to find the new `connection_id` and passes it to the second as `default_connection_id`, since an app needs a default connection before its actions can run.